A bioinformatics lab member reads a shell script, finds it harmless, and ten minutes later allows the agent's request to run it. The output lands in an unexpected folder, and the script's contents no longer match what she read.

Her pipeline uses Claude Managed Agents with async tools (beta, header `managed-agents-2026-04-01`), where the agent calls tools from scripts and other calls can continue while one waits for confirmation. During that wait, those calls can change files, the shell's working directory and its environment variables. A confirmation covers the call's input, here the command text. It doesn't cover the files or the shell state that the call reads.

When she reviews a call, she now asks what it depends on beyond its input. A command that names a file, uses a relative path or reads a variable can behave differently by the time she allows it.